"Who do I actually ask?" A purchasing manager at a retail chain has been told by her marketing department that it wants a partner's tool built on Claude. She knows that her company has already committed to spending with Anthropic, and she would like to put part of that toward the purchase.

She should reach out to her company's Anthropic account team. That is how an organization gets started with buying through the Claude Marketplace, which features Claude-powered tools for enterprise customers.

The condition is an existing Anthropic spend commitment. An organization that has one can apply some of it toward Claude-powered partner solutions. Her company meets that condition, so part of its commitment can go toward the tool, provided the tool is among the solutions on the Marketplace.